# Anti-patterns: five Claude Fable 5 habits to drop on Claude Fable 5.2

Each habit below turns up in Messages API code that builds its own `messages` array.

**Forcing the tool.** `tool_choice` values `{type: "any"}` and `{type: "tool", ...}` return a 400 error on Claude Fable 5.2. Use `{type: "auto"}`, name the tool in the `user` turn, and set `strict: true` on the tool so the call matches its schema. If the forced call existed only to get schema-valid JSON, switch to JSON outputs. An organization with customer-managed encryption keys has neither feature on this model, so it keeps `auto` and the instruction and validates tool input in code.

**Putting a mandatory call in the user turn.** When the application requires a specific call, move the instruction into a mid-conversation system message, a `role: "system"` entry appended after the latest `user` turn. This works only on platforms that support such messages.

**Rewriting the past.** On Claude Fable 5.2, a `thinking` block is valid only against the `system` prompt, `tools` and messages that preceded it. Keep history append-only: freeze `system` and `tools` when the session starts, send later changes as `role: "system"` messages where the platform offers them, and trim context on the server.

**Filtering out empty thinking.** Every `thinking` block goes back unchanged on every turn, and that includes the empty ones.

**Changing `output_config.effort` between requests.** To adjust how deeply Claude Fable 5.2 thinks without losing prompt cache hits, send a per-message effort `role: "system"` message instead. The feature is in beta and isn't available on every platform.